**What StartRawRecording() does and does not do**

`StartRawRecording()` in the Zoom Meeting SDK enables raw media flow to a meeting bot. It does not create a finished MP4 by itself, as the Zoom plugin's meeting-bots guide warns. After the call, the developer still has to persist the PCM/YUV data (raw audio and raw video) or post-process it with their own pipeline. The guide calls it on the meeting's recording controller:

```cpp
SDKError err = recordCtrl->StartRawRecording();
```